A freelance consultant has finished reviewing a client's Google Ads account and holds a long list of findings. The client's director will not approve changes from a loose list. She wants to see what comes first, what supports each item, who is responsible, and what limits apply.

That step from findings to plan is covered by `google-ads-action-plan`, a skill in the Google Ads Optimizer plugin by Automations.app, available in the Claude marketplace. It takes a Google Ads audit and turns it into an optimization plan that is prioritized and ready for review. The plan carries evidence, owners and guardrails.

Each of the director's questions has a counterpart: prioritization sets the order, evidence backs the items, owners assign responsibility, and guardrails mark the limits. The starting material is an audit, and the same plugin has a separate skill, `google-ads-audit`, for running one.